# Code review: three wrong assumptions about Anthropic Go SDK calls

A pull request using the Anthropic Go SDK (anthropic-sdk-go) contained these lines, where `client` is the SDK client and `ctx` is a `context.Context`:

```go
// read the batch results
results, err := client.Messages.Batches.ResultsStreaming(ctx, messageBatchID, resultsQuery)

// cancel the batch
batch, err := client.Messages.Batches.Delete(ctx, messageBatchID, deleteBody)

// fetch the file's content
content, err := client.Files.GetMetadata(ctx, fileID, metadataQuery)
```

**First call: this does not compile.** `ResultsStreaming` has a single return value, `*jsonl.Stream[anthropic.MessageBatchIndividualResponse]`, so there is no `err` to assign. It takes `anthropic.MessageBatchResultsParams` and sends GET /v1/messages/batches/{message_batch_id}/results.

**Second call: the method does not match the comment.** `Delete` takes `anthropic.MessageBatchDeleteParams`, sends DELETE /v1/messages/batches/{message_batch_id} and returns `(*anthropic.DeletedMessageBatch, error)`. Cancelling a message batch is the job of `client.Messages.Batches.Cancel`, which takes `anthropic.MessageBatchCancelParams`, sends POST /v1/messages/batches/{message_batch_id}/cancel and returns `(*anthropic.MessageBatch, error)`.

**Third call: metadata is not content.** `GetMetadata` takes `anthropic.FileGetMetadataParams`, requests GET /v1/files/{file_id} and returns `(*anthropic.FileMetadata, error)`. A file's content comes from `client.Files.Download`, which takes `anthropic.FileDownloadParams`, requests GET /v1/files/{file_id}/content and returns a raw `(*http.Response, error)`.

Suggested revision:

```go
var resultsQuery anthropic.MessageBatchResultsParams
results := client.Messages.Batches.ResultsStreaming(ctx, messageBatchID, resultsQuery)

var cancelBody anthropic.MessageBatchCancelParams
batch, err := client.Messages.Batches.Cancel(ctx, messageBatchID, cancelBody)

var downloadQuery anthropic.FileDownloadParams
resp, err := client.Files.Download(ctx, fileID, downloadQuery)
```

The second and third fixes change the parameter type along with the method name, since each of these methods has a params type of its own.